**1.5 seconds and 60 seconds: limits on hooks at the end of a Claude Code session**

Two figures describe how long Claude Code waits for hooks when a session ends: it starts from 1.5 seconds and can stretch automatically as far as 60 seconds. The stretch follows the largest `timeout` set on a hook in a settings file. A `timeout` on a plugin-provided hook doesn't count, so a plugin's long timeout leaves the allowance unchanged. These figures are the default time budget for SessionEnd hooks, which `CLAUDE_CODE_SESSIONEND_HOOKS_TIMEOUT_MS` can override.